Flagged messages from all of the organizations under one parent organization can be readable by a single key on Claude Platform. That is true of some keys among two groups that, in some organizations but not all, can read the flagged messages of Safety Cases. Safety Cases are what the beta Safety Cases API lists and responds to. One group is keys holding `read:org_audit`, and the other is keys holding `read:compliance_user_data`.